**Deleting the organization policy file or removing the Claude GitHub App**

The organization policy file and the Claude GitHub App on the config repository are both needed for Claude Approvals organization rules. Delete the file, or remove the App from that repository, and the rules stop applying. Before either action, remove `"@name"` and `org/<name>` references from your repositories' policy files. In repositories that will have no rules left, also check how GitHub treats stale approvals and stop requiring the **Claude Approvals** check. Afterward, dismiss Claude's approving reviews on open pull requests in those repositories.